A publishing house archives its editors' Claude chats with the Compliance API, including the files generated in them. Reviewing logs from early December 2026, the developer finds scattered 400 responses reading `Invalid claude_gen_file_id format`. Every one involves an ID that begins with `claude_file_`, so she considers skipping such IDs.

Skipping them would be a mistake, because the IDs were valid. Until December 11, 2026, a bug made the Compliance API's generated-file download and metadata endpoints reject IDs starting with `claude_file_` with that 400 error, and an export could miss files as a result. Both endpoints now accept every ID found in a chat message's `generated_files` array. The archiver should send each ID from that array to the file endpoints, whatever its prefix, and exports made before December 11, 2026 are worth checking for gaps.